Who should run the tool loop is the deciding question when you want Claude to keep working during a slow tool call. If you plan to operate the loop in your own application, tracking running calls and sending their results yourself, use async tools on the Messages API with a supported model like Claude Opus 5. If you want Anthropic to operate that loop for you, the fit is async tools in Claude Managed Agents.